"Please consult our documentation at platform.claude.com/docs or try again without the header" is the closing sentence of the Claude API's `400` error for a bad beta name. The header that it means is `anthropic-beta`, which enables experimental features. The sentence offers two ways forward: look the feature up, since each feature's documentation states the exact beta name to send, or resend the request with the header removed. The error appears for invalid names and for betas that the organization can't access.